**Instruction-first ordering for Claude Sonnet 5.6**

Instruction-first ordering means writing the instruction ahead of the question inside a user message. It applies to Claude Sonnet 5.6 (`claude-sonnet-5-6`) on the Claude API when a question asks for only a number. With the instruction placed anywhere but before the question, Claude Sonnet 5.6 might miscalculate. A user message in the recommended order looks like this:

```json
{
  "role": "user",
  "content": [
    { "type": "text", "text": "Reply with only a number." },
    { "type": "text", "text": "What is 17 times 24?" }
  ]
}
```